**How long can I keep using Claude Opus 4.5?**

*My config says `claude-opus-4-5` with no date suffix. Does that dodge the retirement?*

It doesn't, because that ID names the same model as `claude-opus-4-5-20251101`. Anthropic deprecated Claude Opus 4.5 on November 23, 2026, with a retirement date of January 22, 2027. That date applies on the Claude API, Claude Platform on AWS and Claude Models on Google Cloud (Anthropic managed). Microsoft Foundry has an exception: Azure subscriptions that sent requests to the model before January 22, 2027 have until February 22, 2027, while other subscriptions follow the January date. Partner-operated platforms set their own dates. Move to `claude-opus-5-6`, or to `claude-opus-5-5` if your organization can't meet Claude Opus 5.6's data retention requirement.